# Glossary for publishing a Linked billing app

These terms come up in the Claude Console when you publish or change a Linked billing app, which bills Claude API requests to linked customers under the Claude Platform OAuth beta. Organizations with invoiced billing skip both domain proof and review.

**Domain.** A hostname minus a leading `www.`. The homepage `https://www.example.com` has the domain `example.com`, and the homepage's domain is the app's domain.

**Proven domain.** A domain whose control you've shown with a DNS TXT record. It covers itself plus its subdomains and remains proven.

**Sibling subdomains.** Hostnames such as `app.example.com` and `auth.example.com`. A homepage on the first gives no coverage to a redirect URI on the second, whereas a homepage on `example.com` covers the pair.

**Message in place of a record.** A notice that the **Prove your domain** dialog box can show, for instance that your organization already has 20 domain names. It blocks you until it's resolved. Anthropic support can help.

**Spend cap.** The most that your app can bill a given customer in a month, labeled a monthly spend limit on the approval page. Its rules bind the person who links as well as the customer's Admin and Billing members in the Console.

**Approved change.** The outcome that makes a changed app live again. Linking reopens to any eligible customer, the **Test users** list is hidden, and the cap rules for testing no longer apply.

**Not approved.** The status after Anthropic rejects the app or a change to it. After a rejected change to a live app, linking stays restricted to test users, and the testing cap rules continue.